A library's reading-recommendation kiosk follows a helper agent that writes book summaries. It stops listening after the first complete message, and the developer suspects later summaries from the same turn are being missed.

One message does not mark the end of the work, since a turn can include several model requests. Claude Managed Agents (beta) has a specific signal on session thread streams: `session.thread_status_idle`, emitted when the thread's turn completes and the thread goes idle. A Python SDK loop over `client.beta.sessions.threads.events.stream` exits on it:

```python
for event in stream:
    match event.type:
        case "event_delta":
            print(event.delta.content.text, end="")
        case "session.thread_status_idle":
            break
```

The name differs from `session.status_idle`, which ends the equivalent loop on the session-level stream. The kiosk should still display each buffered `agent.message` as the final text, because `event_delta` fragments are only a preview.